**Q: Someone told me cross-session recall on Claude Platform means building a second "memory agent" next to my main one. That sounds heavy. True?**

That isn't necessary. Anthropic's memory tool persists state across conversations, and it goes in the same `tools` array as whatever else your agent uses:

```json
{
  "tools": [
    { "type": "memory_20250818", "name": "memory" },
    { "type": "bash_20250124", "name": "bash" }
  ]
}
```

Here bash stands in for your working tools: they do the work while memory carries information between sessions. Add it to any agent that needs to remember prior sessions. A support agent can recall a customer's earlier issues, for example, and a project assistant can track the decisions made last week.